Facing an empty file, a freelance developer named Grace has to make a client's agent conversations readable from several servers. She understands that something must write records and something must read them back, but she would like to see working code first.

Both Claude Agent SDK repositories include runnable reference adapters for the `SessionStore` interface, which mirrors session transcripts to an external backend. The TypeScript ones are under `examples/session-stores/` in `anthropics/claude-agent-sdk-typescript`. The Python ones are under `examples/session_stores/`, with an underscore, in `anthropics/claude-agent-sdk-python`.

There is one adapter per storage type: S3 for object stores, Redis for key-value stores, and Postgres for relational databases or document stores. Each shows how the two required methods, `append` for writing entries and `load` for reading them back, map onto that kind of backend. They are not published as packages, so Grace copies the closest one into her project and adapts it.